A team on Microsoft Foundry that plans to use the Hosted on Azure option can choose Claude Sonnet 5.6 but cannot choose Claude Opus 5.6. Sonnet 5.6 comes with either of Foundry's two hosting options, so it leaves the decision open. Opus 5.6 is limited to a single one, and a Foundry user who wants that model must pick Hosted on Anthropic.